High input-token volume combined with little difficult reasoning is the profile of a job worth moving to a less expensive model. Finding sources, reading them and pulling out details match that profile. Planning the work, checking results and synthesizing an answer remain with the larger model. In Claude Managed Agents (beta), this division is set up as a multiagent session: a large-model coordinator that delegates its research reading to a worker on a small model.